Secret rotations and config changes reach a Claude apps gateway on ECS Fargate by different routes when it is managed with the example Terraform module in anthropics/claude-code. Changing only secrets needs no new image, because a hash of the managed secret values is stamped into the task definition and the service rolls. Editing `gateway.yaml`, or moving to a newer gateway version, does need one, and the module builds no images itself. The operator reruns docker build and push with a fresh tag, then updates `image_tag`.